Every Monday, the scheduling agent at a chain of pottery studios seems to have vanished, along with all its past sessions. The host machine restarts on Sunday nights, and the developer has been recreating the agent with a script.

The team runs self-hosted Claude Managed Agents without a database. In that setup the server, `cma-server`, keeps its data in memory, and a restart erases it. That data covers the agents, the sessions, and each session's history.

The fix is to give the server a PostgreSQL database, version 16 or later. The server then stores its data in the database, so the agent and its session history are still there after the Sunday restart. If the studios' existing PostgreSQL install is older than 16, it doesn't meet the requirement. The database runs inside your network as part of the deployment, and running and securing it is your job.